`computer_20251124` is an earlier version of the computer use tool. Claude Sonnet 5.5 does not accept it on two platforms: the Claude API and Claude Models on Google Cloud (Google managed). Computer use code written for Claude Sonnet 5 that declares this tool version can therefore break when it moves to `claude-sonnet-5-5` on either platform.